Brand positioning under pressure is revealed by the language that sales reps use to handle objections, and brand voice that works is represented by successful calls. Further signals come from setting top-performer wording beside average-performer wording and from spotting openings and closings that stay consistent. All of this is advice for reading Gong calls, given in the discover-brand skill of the Brand Voice plugin, a Tribe AI plugin for Claude Cowork.